An implied upside of 10.0% results when a DCF price per share of $46.19 is compared with a current stock price of $42.00. The $46.19 itself is an equity value of $4,619M divided by 100M diluted shares outstanding. These are illustrative figures showing the last step of a discounted cash flow valuation: equity value over the diluted share count, then a comparison with the market price. They come from Task 3 (Valuation Analysis) of the initiating-coverage skill in the equity-research plugin of Anthropic's financial-services GitHub repository.